A librarian, Odile, uses an agent to go through a catalogue results page with hundreds of entries. The page's structure is far too large to come back in one read, and she wonders where the ceiling is.

Her agent uses `read_page`, the tool in the Claude Messages API's browser toolset that returns a page's accessibility tree. Its output is capped at 50,000 characters. When a read exceeds that cap, there are two ways to narrow it.

The first is `ref`, an element reference from which to read only a subtree:

```json
{"ref": "ref_7"}
```

The second is a smaller `depth`, which limits how deep the tree goes (the default is 15):

```json
{"depth": 5}
```

For Odile, reading from the reference of the results list or lowering `depth` is the remedy for passing 50,000 characters.